Attach Bundle is a beta endpoint of the Claude API, found among an organization's Claude Tag resources. It attaches a Bundle to a Slack channel or to a Slack workspace. The method is POST, and the path carries one parameter, `bundle_id`, which is the Bundle's identifier, a string starting with `capp_`. The request body names the channel or workspace that receives the Bundle.

```
POST /v1/organizations/claude_tag/bundles/{bundle_id}/targets
```